**When does the SDK tool runner stop?**

Left alone, the beta tool runner in Anthropic's SDKs, which runs tools for Claude and yields Claude's messages, keeps looping until a message arrives without a tool use. There are two ways to stop it sooner. To quit based on something you see while iterating, use `break` at whichever iteration you choose. To put a fixed ceiling on the number of rounds in advance, set the optional cap, `max_iterations` (spelled differently in C#, PHP, Java and Go).